Inheriting a crossword-generation service, a freelancer finds `skills-2025-10-02` attached to a group of requests and no comment explaining it. The calls work today. The open questions are whether the string is needed and whether leaving it matters.

It is the old beta header of the Claude Skills API. The Skills API is out of beta, so a request to it needs no beta header at all. Sending `skills-2025-10-02` anyway does not break anything: the request keeps working, but its response arrives in the old beta shape.

That gives the freelancer a clear order of work. The code that reads these responses currently sees the beta shape, so it should be reviewed in the same change that removes the header. New Skills API calls in the service can be written without the header. The Claude Files API treats its old header, `files-api-2025-04-14`, the same way.